**"It's tunneled" is half of a design note**

In a design note for a museum's collections assistant, the security paragraph says only, "It's tunneled, so it's covered." The developer's reviewer asks what that sentence includes. The assistant uses an MCP server on the museum's network, which Claude reaches through an MCP tunnel in Claude Enterprise.

The security model for these tunnels has two parts: what a tunnel protects and what remains. The Security model reference for Claude Enterprise MCP tunnels sets out both, so the developer rewrites the paragraph under those two headings.

OAuth sign-in shows that some traffic stays outside the tunnel. A tunnel hostname accepts connections only from Claude, so a browser can't load it. The member's browser calls the authorization endpoint, the sign-in URL, which must be public or on a corporate network that the device is on.